**Q: A teammate told me the Zoom Apps SDK has no separate collapse call in its UI APIs, and that `expandApp` handles both directions. Is that correct?**

Your teammate is right. In the Zoom Apps SDK (`@zoom/appssdk`), `expandApp(options)` takes an `action` that is either `'expand'` or `'collapse'`. It is one of three UI APIs listed in the API reference of the Zoom plugin for Claude. The other two are `openUrl(options)`, which takes a `url`, and `showNotification(options)`, which takes a `title`, a `message` and a `type`.

```javascript
await zoomSdk.expandApp({ action: 'expand' }); // or 'collapse'
await zoomSdk.openUrl({ url: 'https://example.com' });
await zoomSdk.showNotification({ title: 'Alert', message: 'Something happened!', type: 'info' });
```

The notification example uses `'info'` as its type.